**How a sandbox pod identifies itself on the upstream Agent Sandbox controller**

Before a self-hosted sandbox pod for Claude Managed Agents gets its work secret (which embeds a short-lived session token), it has to show the `cma-dispatcher` pod who it is. With the upstream kubernetes-sigs Agent Sandbox controller, sandboxes are taken from a warm pool, and the proof is a Kubernetes service-account token whose scope is the dispatcher; the GKE add-on relies on a different proof, a per-sandbox nonce. Presenting the proof and collecting the work secret is the job of the pod's `fetch` container.